A recorded trace behind every finding, fixes that refuse an inconsistent configuration when it loads, and no internet contact whatever the reason: these are the instructions Claude follows when checking how a target's config-file and CLI options interact. They come from the Claude Security plugin for Claude Code, where they govern the third stage of the attack-surface-analysis skill, known as the Configuration Interaction Audit.